**`app.registerTool is not a function`**

`app.registerTool is not a function` is an error in an MCP App view's script, and it points to an outdated SDK. The installed `@modelcontextprotocol/ext-apps` package is older than 1.7.0, the first version that `app.registerTool` works with. That function registers app tools, which let Claude change what the view shows. Two fixes exist: upgrade the package, or register the tools through the `onlisttools` and `oncalltool` handlers with your own JSON Schema.